Enterprise Frontier Safeguards (EFS), in beta on Claude Platform, has a specific placement for companies that have a Business Associate Agreement (BAA) and no Legacy Zero Data Retention (ZDR). Such a company runs EFS in an organization where no workspace holds protected health information (PHI). Its workloads with PHI run in a separate organization that has HIPAA readiness turned on.